**Custom colors for the Claude Code interface: can a plugin bundle them?**

It can. A Claude Code plugin may include color themes for the interface, one file per theme, saved as `themes/<slug>.json`. The file uses fields such as `name`, `base` and `overrides`:

```json
{
  "name": "Dracula",
  "base": "dark",
  "overrides": {
    "claude": "#bd93f9",
    "error": "#ff5555"
  }
}
```

This theme uses the `dark` base and overrides the `claude` and `error` colors. Users find it in `/theme` under the value of its `name` field, here `Dracula`, and the entry is marked as coming from the plugin. If the plugin is `my-plugin`, the list shows the theme as from `my-plugin`.